**Working on a different model than your project or admin configured**

A Claude Code session may start on a model chosen in project settings or in managed settings when you want another one for the work at hand. You can change it from inside the session, but expect the configured model to return each time a new session begins. The tool for this override is `/model`, typed either with an alias or model name, or with no argument to open the model picker.